**Scope of the damage from a dropped thinking block**

A dropped thinking block, one that the Claude API removes from a request, touches only one of the three prompt cache tiers. The messages cache changes starting at the position of that block. The tools cache and the system cache, which cover content rendered before the messages, stay intact. A drop can happen when the block is replayed to a model that can't read it, or through a history-editing-check `drop_block`; these are examples, and any block that the API drops has the same effect. No cache-preserving form exists for this event.